**Q: I found a folder called `src/internal/qs` in the anthropic-sdk-typescript repo. Did Anthropic write that from scratch, and why does it have its own license file?**

It wasn't written from scratch. The `src/internal/qs` directory in the GitHub repository anthropics/anthropic-sdk-typescript holds a vendored version of neoqs, meaning a copy of that project's code kept inside the repository. neoqs is a TypeScript rewrite of qs, a query string library. The `LICENSE.md` file in that directory carries the terms for this code, which are the BSD 3-Clause License. Its copyright line reads "Copyright (c) 2014, Nathan LaFreniere and other contributors", with the word "contributors" linking to the neoqs contributors page on GitHub.